**Small requests turn large, then small again**

On the Claude API, an agent using message threads (beta) with server-side fallback may switch from short continue requests to full-conversation create requests for several turns, with no 404 error in between, and later switch back. The API doesn't store turns that a fallback model wrote, so the SDK thread helper retains each such response and creates a thread anew, with the same `model` and `fallbacks`, until the requested model answers. The helper recognizes these turns by a `fallback_message` entry in the response's `usage.iterations`.